Efficient mode for unified Chat and Cowork can be switched on or off by an administrator, either for an organization or for a role. The matching entry in Claude's compliance activity feed (`GET /v1/compliance/activities`) does not have "efficient" in its name: the type is `org_model_low_agentic_mode_updated`. Its `enabled` boolean reports the current state. This excerpt shows efficient mode turned on for a whole organization:

```json
{
  "type": "org_model_low_agentic_mode_updated",
  "enabled": true,
  "principal_type": "org"
}
```